**Inspecting or changing the script behind a workflow run**

To see exactly how Claude organized the subagents in a Claude Code dynamic workflow, ask Claude for the path of the run's script, which it receives as the run begins. That file lets you review the logic, compare it with a previous run's script to see what changed, or make edits and then ask Claude to relaunch using the modified file. Unless the run was started from an existing script file's path, you'll find the file under your session's directory inside `~/.claude/projects/`.